Extra query parameters can ride on the MCP Inspector's OAuth authorization request for a given server, except for reserved keys, which are discarded with a warning. They belong in `oauth.authorizationParams` in the catalog entry. When the endpoints in the authorization server's metadata are not the ones to use, the entry can replace them: the advertised `token_endpoint` through `oauth.tokenUrl`, and the advertised `authorization_endpoint` through `oauth.authorizationUrl`.